Rainbow-colored text in the Claude Code terminal prompt is the signal that the effort-raising keyword can take effect. If the word sits inside quotation marks, appears within a file path, or is blocked by a lower effort limit, it cannot lift the turn to xhigh effort and the colors do not appear. The keyword that gets this treatment is `ultrathink`.